### Where does a per-call retry option go?

**Question.** Go beginner here. I searched `anthropic.MessageNewParams` for a retries field to bump one important call up to five. Where is this set?

**Answer.** It's a request option, passed as an extra argument after the params. In the Anthropic Go SDK, `option.WithMaxRetries()` works on a single call as well as on the client:

```go
message, err := client.Messages.New(
	context.TODO(),
	anthropic.MessageNewParams{
		MaxTokens: 1024,
		Messages: []anthropic.MessageParam{
			anthropic.NewUserMessage(anthropic.NewTextBlock("Summarize Go interfaces.")),
		},
		Model: anthropic.ModelClaudeOpus5_6,
	},
	option.WithMaxRetries(5),
)
```

This request to Claude Opus 5.6 may be retried up to five times. Other calls keep the client's setting, which is 2 unless you changed it in `anthropic.NewClient`.